**`organization_uuid` and `workspace_id` on a local session**

In a Claude Compliance API local session object, `organization_uuid` is the UUID of the child organization that the session belongs to. `workspace_id` is the workspace identifier, a tagged ID with the prefix `wrkspc_`. It can be null, which is the value for sessions that aren't attributed to a workspace. Example values:

```json
"organization_uuid": "9a1e0000-0000-0000-0000-000000000000",
"workspace_id": "wrkspc_01SvYKoWVRVHoEbwESNvzYdR"
```